**How to run the first checks on a merge-queue alert**

The fictional example reference `skills/triage/references/merge-queue.md` in Anthropic's anthropics/oncall-kit repository gives four first checks. They are run in order, and triage stops once the timeline explains the symptom.

1. **Compare depth with throughput.** Depth is how many pull requests (PRs) are waiting, and throughput is how many merge per hour. When depth grows while throughput stays normal, PRs are arriving in a wave. When depth grows while throughput falls, the stall is real. The example query names a `{{metrics}}` capability placeholder instead of a vendor:

   ```
   (query: {{metrics}} → mq.depth, mq.merges_per_hour, last 6h vs yesterday)
   ```

2. **Look at the head of the queue.** Because the queue processes PRs in order, one unmergeable PR in first position looks like a systemic stall. Check that PR's own status and how long it has held the position.

3. **Build the timeline.** List what changed in the window: pipeline-definition merges, CI-infra deploys, flag ramps and runner capacity events. The example draws these from three placeholders:

   ```
   (sources: {{deploys}}, {{flags}}, {{code}})
   ```

4. **Run the merge wave check.** A high rate of commits per hour, with the latest trunk build finished green, is a wave and not an incident. Say so and stop. A trunk build that is still running leaves the question open, since, in the reference's words, "absence of failures on an unfinished build proves nothing."